**Q: I've never installed anything into Outlook before. How do I add Claude just for myself?**

Installing Claude for Outlook for yourself takes three steps:

1. Go to the Claude for Outlook listing on Microsoft AppSource: https://marketplace.microsoft.com/en-us/product/office/WA200010724?tab=Overview
2. Select "Get it now".
3. Open Outlook, open or select an email, select the Claude button, and sign in with your Claude account.

The Pro, Max, Team, and Enterprise plans include the add-in, and the Free plan does not. In desktop Outlook the add-in may not show up right away, so restart Outlook if the Claude button is missing. On a work account, your Microsoft 365 administrator may need to let you install store add-ins or deploy it for you.